**Where to bind the boundary when Claude Tag uses no service account**

A Principal Access Boundary policy, which limits access to Google Cloud resources outside those it lists, has to be bound to the principal set containing the identity Claude acts as. In a Claude Tag connection without a service account, that identity is the federated one, admitted through the workload identity pool. The set that contains it, along with every other identity in the same pool, is the workload identity pool's principal set, so the policy is bound there.